**Architecture decision record: a single lookup for Claude user profile IDs**

**Status:** accepted.

**Context.** Our services in Python, Java, PHP, C# and Go call the Claude API for end customers. Anthropic attributes a request to a customer through the `anthropic-user-profile-id` header, whose value is the `uprof_` ID of that customer's user profile. Our own customer ID is the wrong value. The header belongs on all of a customer's requests, including token counting, Message Batches and OpenAI SDK compatibility requests.

**Decision.**

1. The `id` returned when a profile is created (for example `uprof_011CZkZCu8hGbp5mYRQgUmz9`) is saved on the customer record, and all instances read it from there.
2. One API client wrapper per language resolves the signed-in customer, reads the stored ID and passes it to the SDK, which adds the header.

The Python wrapper ends in this call, where `profile_id` came from the customer record:

```python
message = client.messages.create(
    model="claude-opus-5-6",
    max_tokens=1024,
    messages=[{"role": "user", "content": "Hello, Claude"}],
    user_profile_id=profile_id,
)
```

The other wrappers set the equivalent option:

| Tool | Option |
| --- | --- |
| Java | `.userProfileId()` |
| PHP | `userProfileID` |
| C#, Go | `UserProfileID` |
| `ant` CLI (scripts) | `--user-profile-id` |

**Rejected alternatives.**

- *Each instance creates a profile when it first sees a customer.* Every create call makes a new profile, so one customer would end up with several.
- *The browser or mobile app sends the ID and we forward it.* A customer could substitute another customer's ID and send requests under that profile.
- *Each feature team sets the ID at its call sites.* A single shared place, either a wrapper or a gateway, leaves fewer paths that can be missed.